**String settings in the Compliance API's effective organization settings**

The Compliance API endpoint `GET /v1/compliance/organizations/{organization_id}/settings` returns the settings currently in force for an organization, after all policies are applied. Entries in the `settings` array whose `type` is `"string"` carry one text value, and null means no value is configured. Some of these strings are identifiers, and others are drawn from a short fixed vocabulary.

*Identifiers.* `claude_code_default_worker_pool_id` holds the ID of the default pool of self-hosted runners for Claude Code cloud sessions. Administrators know it as the "Default environment" setting. When nothing is configured, the value is null.

`claude_data_certified_queries_plugin_id` names the plugin chosen to store the organization's Claude Data certified queries. An ID here does not prove that the feature is active: the endpoint still returns it when certified queries are turned off, and even after the plugin has been deleted. The value is null in two cases, when no plugin is chosen and when the chosen plugin's ID was not recorded.

*Fixed vocabularies.* `claude_code_review_level` gives the default level for Claude's code reviews, which is `low`, `medium`, or `high`. It is a fallback that applies to repositories without a review level of their own, so it says nothing about a repository that has one.

`claude_in_slack_access_mode` describes who can use Claude Tag, and it has three values:

| Value | Who can use Claude Tag |
|---|---|
| `open` | Anyone in a connected workspace, such as Slack |
| `require_linked` | Members who linked their Claude account |
| `require_permission` | Members whose role allows it |

A setting that the organization's administrators cannot change, for example one that is not available to the organization, is generally omitted from the list, so a client should expect that any of these names may be missing.